# Access Audit Checklist for Tenant-Owned Custom Skills

Run through these checks on any multitenant product that stores customers' custom Agent Skills (uploaded folders of instructions, scripts and resources) with the Skills API on Claude Platform.

**1. Does each tenant have a workspace of its own?**
Pass only if the mapping is one to one. Custom Skills are isolated at the workspace boundary, and a dedicated workspace is what gives a tenant hard isolation from the rest.

**2. Is the Default Workspace free of tenant Skills?**
All service accounts can use the Default Workspace, as can any user whose organization role allows API access. Adding one of them to a tenant's workspace leaves that access in place.

**3. Are tenant Skills reached only with workspace-scoped keys?**
Skills that must stay separate need their own workspace and keys scoped to it.

**4. Does a cloud provider's IAM decide access?**
It does on Claude Platform on AWS and on Claude Models on Google Cloud (Anthropic managed). IAM means identity and access management. On either platform, review the cloud access rules before counting check 1 as sufficient.

**5. On Claude Platform on AWS, do policies refer to the intended workspaces?**
An IAM policy there is able to name a workspace in order to grant access or deny it. Compare the named workspaces with the tenant list.

**6. On Claude Models on Google Cloud (Anthropic managed), do tenants share a project?**
Fail if they do and the design depends on workspaces for separation. An IAM role extends to every workspace in the Google Cloud project, so those workspaces don't restrict who reads, uses or manages their resources.